A baker in a small town has finally started a blog about her sourdough experiments. Her own photos cover the loaves, but she wants sharp pictures of wheat fields and old mills for the post headers, and she has no budget for stock photography.

The Unsplash plugin in the Claude marketplace addresses this need. Its listing, at claude.com/marketplace/plugins/unsplash, says it lets users find and use high-quality, free HD images from Unsplash. The listing calls it "Your visual companion for creating websites, blog posts, presentations, and more," so blog posts are one of the uses it names directly.

To start, she opens that marketplace page and selects "Add to Claude," a link that opens in a new tab.